Oskar teaches an evening programming course, and three students hit the same odd behavior in the Claude Code VS Code extension. Before writing anything up, he wants to know whether somebody has already reported it.

The GitHub issues for Claude Code are the place to look: https://github.com/anthropics/claude-code/issues. Users of the VS Code extension can search there for an existing bug or file a new one. Oskar searches for the error text his students saw, and if nothing matches, he files an issue describing it.

He can also report from inside the extension, with Claude Code v2.1.229 or later, by typing `/bug` or `/feedback` or by clicking `/` and **Report a problem**. That report goes to Anthropic only when he is signed in to Anthropic on a first-party connection.